A site supervisor starts a task on his office laptop's browser, then has to leave for a job across town with only his phone. He worries that he will need to explain the whole thing again from the start.

With Claude in Chrome, every conversation saves to the user's history. Sessions live with the account, not the machine, so a session he starts in Chrome can be picked up on desktop or mobile without re-explaining. He opens the conversation on his phone and continues.

The same holds for skills. If he saves a skill in the Claude in Chrome side panel, that skill runs from any surface, so it is available to him outside the browser too.